At a game studio, a chat bot posts a weekly tally of passed security controls for the studio's Claude Enterprise organization. An administrator opens the Security posture page, sees larger numbers, and files a bug against the bot. The bot counts entries from the Compliance API's Security posture results endpoint, `GET /v1/compliance/organizations/{organization_id}/security_posture`, and its arithmetic can be correct while the figures still disagree.

One reason is coverage: the response leaves out some controls that the page counts, so the bot's passed number and its total can both be lower. Another is timing. Every request evaluates all controls afresh, and every load of the page does too. A setting may change between the two, or it may be unreadable for one evaluation and readable for the other. The developer can label the tally as computed from the API and print the response's `evaluated_at` time beside it.